To walk through every member of an Anthropic organization from TypeScript without writing code that requests each page, a developer uses asynchronous iteration. The Claude Admin API returns members in pages, and the TypeScript SDK moves from one page to the next inside a `for await` loop. The list to iterate comes from the `users.list` method under `client.beta.organization`, called with `{ limit: 10 }`.

```typescript
const members = client.beta.organization.users.list({ limit: 10 });
for await (const member of members) {
  // handle one member
}
```